A market-research product has its agent fetch competitor web pages while a draft report sits in the same sandbox. The developer wonders what a page with hidden instructions could make the agent do with that draft.

This is prompt injection, and in Claude Managed Agents (beta) it can arrive through fetched web content, repository files, third-party tool output or other untrusted input. Because an allowed host accepts uploads from the sandbox, an injection could copy files out that way.

Two measures lower the risk. First, give the `bash` tool the `always_ask` or `auto` permission policy. Second, when the cloud environment specifies no `packages`, keep `allow_package_managers` at `false` and allow only the hosts the job needs. In Python:

```python
environment = client.beta.environments.create(
    name="market-research",
    config={
        "type": "cloud",
        "networking": {
            "type": "limited",
            "allowed_hosts": ["www.example.com"],
        },
    },
)
```